**I used `cma/` as the secret prefix with AWS. Can I keep it for a self-hosted Claude Managed Agents server on Azure Key Vault?**

No, the required ending depends on the store. `secret_store.prefix` (`CMA_SECRET_STORE__PREFIX`) begins the name of every secret that the server creates, and it is required whenever `secret_store.type`, which selects the secret manager, is set.

| `secret_store.type` | Prefix must end with |
| --- | --- |
| `aws_secrets_manager` | `/` |
| `hashicorp_vault` | `/` |
| `gcp_secret_manager` | `-` or `_` |
| `azure_key_vault` | `-` |

For Azure Key Vault, a prefix like `cma-` fits the rule. The same `cma-` would also be valid for Google Cloud's secret manager, while `cma/` suits only AWS Secrets Manager and HashiCorp Vault.